A consultant wants two things waiting for her every Monday: a digest of client discussions pulled from Slack with some web research added, and a look at spending in the accounts she linked in Claude's Personal Finance.

A scheduled task in Claude Cowork, available on all paid plans, handles the first request. Scheduled tasks have the same capabilities as regular Cowork tasks, including connected tools, skills, and installed plugins. They can search Slack, query files, run web research, and generate reports, using whichever connectors and plugins she has set up in Cowork.

The second request won't work on a schedule, because scheduled tasks can't use linked accounts in Personal Finance. She should write the task's prompt around the Slack digest and the research, and leave the linked accounts out of it.